**Which folders does a new plugin start with?**

A data engineer is about to build his first Claude Code plugin, and he has seen older examples with a folder for commands. He wants to know which directories belong in a new one.

Phase 4 of `/plugin-dev:create-plugin`, the guided workflow command in the plugin-dev plugin, has Claude scaffold the layout in bash:

```bash
mkdir -p plugin-name/.claude-plugin
mkdir -p plugin-name/skills/<skill-name>   # one dir per skill, each with a SKILL.md
mkdir -p plugin-name/agents                # if needed
mkdir -p plugin-name/hooks                 # if needed
# Note: plugin-name/commands/ is a legacy alternative to skills/ — prefer skills/
```

Each skill gets its own directory under `skills/`, holding a `SKILL.md` file. The `agents` and `hooks` directories are created only if the plugin needs them. The folder he remembers, `plugin-name/commands/`, is a legacy alternative, and the command prefers `skills/`.